An EFS workspace, one that uses Anthropic's beta Enterprise Frontier Safeguards, can take over requests that fail under Legacy ZDR (Zero Data Retention). The failure occurs when a Claude model requires data retention and Anthropic hasn't authorized the organization to use it under Legacy ZDR. A workspace on Anthropic-managed storage is a second option, with the difference that Anthropic stores encrypted copies of the prompts and responses there.